A graduate student has survey results in a CSV file, a lab budget in Excel, and a schedule in Google Sheets. She wants to work on them with Claude and then hand her advisor a regular file.

Claude Sheets, the spreadsheet built into Claude (in beta on Pro, Max, Ultra, Team, and Enterprise plans), handles both directions. To bring data in, she can import a CSV file, import from Google Sheets, or import from Excel. For a few rows, pasting from Excel or Google Sheets is also available. Excel macros, VBA, Power Query, DAX, and print layout are not supported.

To download a sheet, she exports it as an .xlsx or CSV file, which she can give to her advisor. If she wants to continue working in another tool, she uses "Send to."